**We set every cache to 1 hour "to be safe." Our pipeline never idles, though. Are we overpaying?**

Probably, if your turns follow each other closely. Writing to the prompt cache costs more at the 1-hour duration than at 5 minutes, and without long gaps the extra lifetime goes unused. On Anthropic's triage job on Claude Sonnet 5.5 (September 24, 2026), the 5-minute setting cost 19% less than the 1-hour setting on average with no pauses. The three runs ranged from 3% to 32% less, and the higher 1-hour write price alone predicts about 20%. With a 2-minute pause before every turn, which is shorter than the 5-minute lifetime, the 5-minute setting was 21% to 24% cheaper in every run.